**Speeding up PostgreSQL queries**

Concurrent access to PostgreSQL calls for connection pooling, and common filter conditions call for partial indexes. Columns that queries often filter or join on should be indexed. When a subquery is correlated, `EXISTS` is the choice over `IN`. The command for profiling a query is `EXPLAIN ANALYZE`. These five recommendations make up the PostgreSQL performance advice in sql-queries, the SQL-writing skill that Anthropic publishes with the Data Analyst plugin in its knowledge-work-plugins repository.